**Analysis, estimate and judgment compared**

In the trade-study-report skill of Anthropic's Claude for Manufacturing plugin, each score that rates a design option against a criterion carries a basis, meaning the kind of evidence behind it. There are three bases. The basis appears in every cell of the table, and the three are counted in the memo header.

| Basis | Definition | Example |
|---|---|---|
| `analysis` | A result from simulation, test or the manifest's `analysis_results` | FEA deflection 0.12 mm |
| `estimate` | Computed from model values by a stated formula, with its inputs | Stiffness scaled as t³ from `wall_thickness` |
| `judgment` | A person's rating | Machinability 3 of 5, J. Okafor |

The manifest in the first row is the variant manifest from the `design-space-explore` skill. A score drawn from it cites the variant ID and the `properties` or `analysis_results` field that supplied it. A score drawn from a simulation report or test data cites the document and the specific result inside that document. The skill's reason is short: "A score with no citation is an assertion."

An estimate sits apart from the other two, being neither analysis nor opinion. Claude is told to label it `estimate`, to print the formula and inputs beside it, and never to let it be read as either neighbor. For the stiffness example, the t³ scaling and the `wall_thickness` input would appear next to the score.

Engineering judgment is accepted as legitimate input, provided that it is explicitly declared as judgment. According to the skill, that legitimacy ends the moment a judgment-based score is presented as though it came from analysis.